The dcf-model skill in Anthropic's anthropics/financial-services repository instructs Claude to create an Excel workbook with two sheets. The sheet named DCF holds the main discounted cash flow valuation model, and the sheet named WACC holds the cost of capital calculation. Sensitivity tables belong at the bottom of the DCF sheet, not on a sheet of their own, a rule the skill marks as critical because it keeps all valuation outputs together.